**Sometimes my MCP tool comes back with a text block that's just `""`. It looks harmless, so do I really need to handle it before it goes to Claude?**

Yes. Anthropic's Messages API rejects empty text blocks, so they have to be removed from a tool result first. The TypeScript client in the Model Context Protocol (MCP) "Build an MCP client" tutorial (TypeScript MCP SDK 2.0.0 or higher) converts each MCP block into a Messages API block, collects them in an array named `content`, and then filters that array:

```typescript
content = content.filter(
  (block) => block.type !== "text" || block.text !== "",
);
```

The condition keeps every block that is not text, such as an image, and every text block that contains something. Because the filter runs after conversion, it also removes a text resource whose text was empty.